**What the GoCardless MCP knows**

The GoCardless MCP is the name that the GoCardless plugin's listing in the Claude marketplace uses when describing what the plugin offers. According to that listing, it provides comprehensive knowledge in four areas: GoCardless API endpoints, integration patterns, webhooks, and code samples. The listing's wording ends with "code samples across all supported languages," and it does not name those languages individually.